**Workforce Identity sign-in with Okta or PingFederate**

Okta and PingFederate are examples of identity providers that require an exact registered redirect URI. A callback port that the operating system picks at each sign-in doesn't fit that rule. For Workforce Identity sign-in in Claude Desktop on 3P with Google Cloud's Agent Platform (formerly Vertex AI), the administrator therefore chooses one fixed port and registers the full URI exactly, such as `http://127.0.0.1:53180/callback`. The same port number goes into the app's configuration, under `inferenceVertexWorkforceOidc`, in the field named `redirectPort`.